Splitting an organization's spend between the `"0-200k"` and `"200k-1M"` context-window pricing tiers is done with the `context_window` dimension of the Claude API's beta Get Cost By Dimension endpoint. Once it is added to `group_by[]`, each row reports its tier in `group.context_window`; without it, that field stays null. Some cost, such as code execution, belongs to neither tier, so a grouped report may also contain rows where the value is null.

```bash
curl -G https://api.anthropic.com/v1/organizations/analytics/cost \
    -H 'anthropic-version: 2026-10-21' \
    -H 'anthropic-beta: analytics-usage-cost-2026-08-24' \
    -H "Authorization: Bearer $ANTHROPIC_API_KEY" \
    -d 'starting_at=2026-09-01T00:00:00Z' \
    -d 'group_by[]=context_window'
```